The date string `2026-10-21` appears in Anthropic's sample curl request for deleting a pending organization invite through the Claude API. It is the value of a request header that the Delete Invite endpoint (`DELETE /v1/organizations/invites/{invite_id}`) marks as optional, so the endpoint does not require callers to send it. That string-valued header is `anthropic-version`, and the full header line in the sample reads `anthropic-version: 2026-10-21`.